Claude Tag read-only mode refuses some manual changes that the Claude Tag API can't make either, whether the mode is on or off. To make one, an organization owner must turn read-only mode off first. Examples include making a refused setting change on the Slack defaults (Claude Tag's **Slack** page in claude.ai), disconnecting a workspace or Enterprise Grid, and attaching a Bundle to a group direct message. The API is in beta for Claude Enterprise organizations only.